**How a user asks Anthropic to remove content**

Users seeking the removal of content should not email the address that Anthropic sets aside for regulators and government authorities. That mailbox does take removal submissions, but the ones it is reserved for are governmental. For a request coming from a user, Anthropic points to a different route: the mechanisms it groups under the name Illegal Content Reporting.